An immunologist has finished refining five test items with Claude and wants to rerun them months from now without hunting for the original text or answering follow-up questions about which paragraph to use.

The wording of the save request matters. Claude Academy's beta course "AI Fluency for Scientists" gives this prompt for saving a personal benchmark as a skill, sent in the same chat where the items were drafted:

```
Save this as a skill so that when I say “run my benchmark,” you answer all five items, grade each one, and give me a table of pass or fail with the reason. Put the five inputs and the passing criteria inside the skill, word for word, so that it runs without asking me anything. Then show me the skill.
```

Placing the inputs and criteria inside word for word makes the skill self-contained, and the last sentence lets her inspect what was saved.